A developer making an app, product or tool that others will use should authenticate to Anthropic with an API key, through either Claude Console or a supported cloud provider. If the developer wants customers to pay Anthropic themselves and never hand over an API key, the app can let each customer connect their own Claude Console organization. That arrangement is called linked billing.